**System messages work, so does the effort form?**

Support for one cache-preserving feature on the Claude API does not imply support for another. An app on Claude Opus 4.8, Claude Fable 5 or Claude Mythos 5 can append text instructions as a system message mid-conversation, but those three models are not listed for the variant that carries `output_config` to change effort. That variant, behind beta `mid-conversation-output-config-2026-07-01`, covers Opus 5, 5.5 and 5.6, Sonnet 5.5 and 5.6, Fable 5.1 and 5.2, and Mythos 5.1 and 5.2. Claude Haiku 5.5 is covered as well, only with thinking on.